**Our MCP server uses OAuth but doesn't offer Dynamic Client Registration. A colleague says that rules out Claude Code. True?**

Your colleague's view misses an update. Claude Code 2.1.81, released March 20, 2026, updated MCP OAuth to support Client ID Metadata Document, abbreviated CIMD and also referenced as SEP-991. The support was added for servers without Dynamic Client Registration, which describes yours. CIMD is therefore the mechanism to look at for your server's OAuth setup. Have the people connecting run `claude --version` to confirm they are on 2.1.81 or later.